Halfway through writing a device policy, a systems administrator hits a placeholder where a web address should be. He is unsure what to type and whether the value includes a secret.

The key is `forceLoginGatewayUrl`, required in the managed settings for the Claude Code command-line tool in Claude for Government (early access). It gives the gateway address that the **Cloud gateway** sign-in screen connects to, and it contains no credentials.

```json
"forceLoginGatewayUrl": "https://<claude-for-government-host>/gateway-api"
```

In the usual case he replaces `<claude-for-government-host>` with the domain name used to access Claude for Government, which is the host in the agency's Claude Desktop `bootstrapUrl` setting. There is one exception. An agency that reaches Claude for Government on a hostname of its own should ask its Anthropic representative which address to use.